A `redacted_thinking` block is what the Claude API can return when part of Claude's reasoning is redacted for safety. It contains encrypted data and no text. It differs from the empty `thinking` block that `display: "omitted"` produces. Developers send it back exactly as they would any thinking block. A filter that retains only blocks of type `thinking` discards it without any warning, and the turn then breaks.